**The Millentic connector beyond Interfaces**

The Millentic connector does more than build Interfaces, which are Millentic's internal apps. It also lets Claude create and edit the rest of a Millentic setup. This covers saved queries and models that keep business logic in one place, along with dashboards, scheduled automations, forms, and reports that deliver recurring analysis.